MagicSchool's moderation layer, driven by Claude Haiku 4.5, was validated against established external benchmarks and the K-12 company's own user data, according to MagicSchool's Chris Rohlfs. He said the company found that it accurately flags concerning cases without overflagging benign content, and that it outperforms alternative moderation services at the speed and volume MagicSchool requires. Rohlfs described it as an additional check among multiple layers of defense, helping teachers identify when students enter potentially concerning content.